**Claude Mythos and cross-system vulnerabilities**

Models like Claude Mythos, according to Anthropic's article of October 6, 2026, help piece together code, configuration and live application behavior. This lets organizations catch ordinary single-file bugs as well as cross-system vulnerabilities, which appear only when components interact. Anthropic reported that security teams at Comcast and Booz Allen used Claude Mythos-class models through Project Glasswing, its limited access program for critical infrastructure defenders, to find, validate and fix vulnerabilities their existing scanners missed.